Although Claude Mythos 5 is no longer the current Mythos model, it is still in service. Its status is Active (verification required). Anthropic released it on June 9, 2026, and it will not be retired sooner than June 9, 2027. The current Mythos model is Claude Mythos 5.2, and Anthropic publishes a migration guide that explains what changes when moving from Claude Mythos 5 to Claude Mythos 5.2.